Observation is allowed and steering is not, for the threads that a dynamic workflow run uses in a Claude Managed Agents (beta) session. A monitoring tool may list those threads, read each one and follow its stream. A "cancel this worker" button has nothing to call, because the threads take neither input nor an interrupt addressed to their ID, and the only route is asking the agent to stop the whole run. No special type marks them: the server creates each one when the workflow needs it, as an ordinary `session_thread`.